**Two ways to check on a running Claude batch**

To see how a batch submitted to the Message Batches API is progressing, either visit the Claude Console or ask the API from code. Checking from code starts with the batch's `id`. The creation response includes it, and listing batches supplies it if it was not saved. Pass that value to the retrieval endpoint, `messages/batches/retrieve`, which the Python SDK exposes as `client.messages.batches.retrieve`:

```python
import anthropic

client = anthropic.Anthropic()

batch_id = "msgbatch_01HkcTjaV5uDC8jWR4ZsDV8d"
print(client.messages.batches.retrieve(batch_id))
```